**All the ways a thinking budget can be the wrong size**

*Quick list, please. What sizes of `budget_tokens` does the Claude API refuse?*

Extended thinking has three size errors, and all are 400 `invalid_request_error` responses:

- **Below the minimum.** Anything under 1,024 fails. Set 1,024 or more.
- **Not less than `max_tokens`.** A budget equal to or larger than `max_tokens` fails when interleaving (thinking between tool calls) isn't in effect. Raise `max_tokens` or lower the budget.
- **Beyond the context window.** With the interleaved thinking beta, `interleaved-thinking-2025-05-14`, a budget larger than the model's context window fails. Reduce it to the context window size or less.

Which upper limit applies depends on interleaving, while the floor is a fixed number.